A desktop administrator and a Claude Owner at the same retailer disagree about who decides whether staff can install the tools they build in Claude as apps on their computers. Both have a say. Installing Claude artifacts as apps, a beta feature, can be controlled in two places: organization settings, at Organization settings > Artifacts on Team and Enterprise plans, and device policy (MDM), which is applied to the computers.

When the two differ, the stricter one applies. If the Owner allows installation but the device policy turns it off, staff on those computers can't use it. If the Owner turns it off, device policy can't bring it back, because its keys can only turn features off.